An async backend writes care reminders for an aquarium-supply store. Its developer needs a customized HTTP client for the calls to Claude, knows that the Anthropic Python SDK runs on `httpx2` (an API-compatible fork of `httpx`), and is about to write `httpx2.AsyncClient(...)` and then copy sensible timeout values into it by hand.

The SDK ships classes that remove the need for that copying. `DefaultAsyncHttpxClient` takes the place of a raw `httpx2.AsyncClient`, and `DefaultHttpxClient` takes the place of a raw `httpx2.Client`. Using them preserves the SDK's default configuration, such as timeouts and connection limits, while the developer changes only the setting that matters.

The store's async service should therefore use `DefaultAsyncHttpxClient`. Its synchronous nightly script does the same with the sync class:

```python
from anthropic import Anthropic, DefaultHttpxClient

client = Anthropic(
    http_client=DefaultHttpxClient(
        proxy="http://my.test.proxy.example.com",
    ),
)
```